Collecting all of Claude's written output into one string is a short LINQ chain with the Claude API C# SDK. Start from `response.Content`, project each block to its `.Value`, discard everything that is not text, and read `.Text` from what is left. The discarding step is `OfType<TextBlock>()`, so the core expression reads `response.Content.Select(b => b.Value).OfType<TextBlock>()`.

```csharp
string answer = string.Join("\n",
    response.Content.Select(b => b.Value).OfType<TextBlock>().Select(t => t.Text));
Console.WriteLine(answer);
```